SDK and `ant` CLI releases that send the `ce-plugins-2026-09-01` header continued to receive hyphens in `content_scan.reason` after the Claude Enterprise Plugins API left beta on December 14, 2026. A value such as `credential-exposure` kept its hyphenated form for those releases. Requests without the header got the underscore form, `credential_exposure`. Because the spelling follows the header, review any code that compares `content_scan.reason` values before you move to a newer SDK or CLI release.